Eight hours is the longest that one agent run can last in riv2025-long-horizon-coding-agent-demo, an archived Anthropic repository. Such a run is called a session. It builds exactly one issue, is known by an ID of 33 characters and is tracked in SSM under `/claude-code/session-id`. Every session is its own invocation of an AWS-managed container environment in which the Docker image and environment variables are held. That environment is the AgentCore Runtime, and its ID goes in `Makefile.local` as `AGENT_RUNTIME_ID`.